**Conversation: the file that was never sent**

*Two administrators of a Claude Enterprise organization discuss file checks, the Inference hooks beta that lets their AI security server allow or deny files uploaded on claude.ai.*

**Ravi:** A member attached a slide deck, changed her mind and never sent the message. Our server still logged it. Is that a bug?

**Marta:** No. The file's details go to our server at the moment of attaching, not when the message is sent. We should tell members that.

**Ravi:** She also said that the attachment paused for a moment.

**Marta:** The upload waits for our verdict. We control the window with **File verdict timeout (ms)**.

**Ravi:** And if our server is down?

**Marta:** When it doesn't answer, **Failure handling** determines what happens.

**Ravi:** Suppose we deny the deck. What does she see?

**Marta:** Usually the `deny_reason` from our server and then our custom blocked prompt message. On some screens and older app versions it can be a general error, or no text at all. The file isn't sent, and she might have to remove it before her typed message will go.

**Ravi:** With files handled, could we switch off **Check prompts and tool calls**?

**Marta:** Keep it on. Pasted text and voice text get no file check. Neither does a plain text or code file that the app reads itself and sends as text with the message. Only a prompt check can see those.

**Ravi:** So the prompt check closes the gap.

**Marta:** Partly. That text can be stored before our server answers, and if it's long, the prompt check might see only part of it, or nothing.